Synthetic data, in the view of Anthropic's forward deployed engineers, should not be relied on for agent evals beyond first prototypes. Their playbook, published December 7, 2026, acknowledges that it can sound like a good workaround but says good eval quality is hard to reach with it. The option they consider better is sanitized and masked historical data, because it keeps the structure and messiness that the agent will actually face.